**Q: I saw something called Rootly in the Claude marketplace. What is it for?**

Rootly is a connector in the Claude marketplace, found at claude.com/marketplace/plugins/rootly-connector. Its listing sums up the purpose in one line: "Connect AI agents to Rootly for incident management, on-call, and reliability data." The connector works through the Rootly MCP server, which gives AI applications such as Claude access to Rootly's incident management platform. According to the listing, a connected agent can query and manage things like incidents, alerts, on-call schedules and retrospectives through the Rootly API. The marketplace page has an "Add to Claude" link for the connector.